`anthropic.BetaToolResultBlockParamContentUnion` is the first return value of a tool handler in the Claude API Go SDK's beta tool runner; the second is an `error`. On success, the handler fills `OfText` and returns `nil`. On a denial or failure, it leaves the union empty and returns the error.

```go
// success
return anthropic.BetaToolResultBlockParamContentUnion{
    OfText: &anthropic.BetaTextBlockParam{Text: "sent to " + input.To},
}, nil

// denial or failure
return anthropic.BetaToolResultBlockParamContentUnion{}, err
```